`seed` is the mode of the `owner-liveness-sweep` action, in anthropics/claude-plugins-community, that is meant for initial adoption. It writes a fresh baseline from live results, the baseline being the `.github/owner-baseline.json` file that maps lowercased owner logins to GitHub account ids. Any owner that does not resolve is reported by `seed` and is never baselined.